**Three ways a refresh token could be sent twice**

Concurrent callers, a crash and a failed save could each put a customer's refresh token on the wire again. Anthropic's full Linked billing refresh sample (Claude Platform OAuth beta) answers all three. Callers wait on a per-customer lock that spans loading the old tokens through storing the new ones, declared in Python as:

```python
connection_locks: defaultdict[str, threading.Lock] = defaultdict(threading.Lock)
```

A failed save to the secret store is retried without refreshing again. For crashes, the stored record is marked before sending, using `on_hold` (`onHold` in TypeScript, Java and PHP; `OnHold` in C# and Go).